An engineer moving a workload from direct Messages API calls to Managed Agents on Claude Platform has to relocate the setting for faster output. What was `speed: "fast"` on each request becomes `speed: "fast"` on the model object of the agent. Were the workload going to Microsoft Foundry, the `speed` field would be dropped, since the deployment sets the speed there. All three arrangements turn on one feature, fast mode, for models that support it.